Fetching a Managed Agents session's resources through AWS involves a regional host and a workspace header. The host is `aws-external-anthropic.$AWS_REGION.api.aws`, followed by the path `/v1/sessions/$SESSION_ID/resources`. Apart from authentication, the curl example carries these headers:

```bash
-H 'anthropic-version: 2026-10-21'
-H 'anthropic-beta: managed-agents-2026-04-01'
-H "anthropic-workspace-id: $ANTHROPIC_AWS_WORKSPACE_ID"
```

That URL and those headers are how the beta List Session Resources endpoint is addressed on Claude Platform on AWS.